**How do I tell whether spend changed after the move to unified Claude?**

*We haven't switched yet. I'd like a before-and-after comparison, but do I have to set up some new tracking first?*

The "before" data is already there. Your Claude Enterprise account holds usage and spend data from how members work with Claude today. Use it to set a baseline ahead of the move to unified Claude, which brings chat and Claude Cowork together, and then track how spend changes against that baseline.

There are three ways to get at the data. You can view it in Analytics, check the Usage page in Organization settings, or bring it into your organization's own tools.